Someone porting a ticket-resale notifier to an event loop copied over a plain `with` block and a plain `for` loop that read a Claude API response body in pieces. The code now uses `AsyncAnthropic`, so both keywords need changing.

The Anthropic Python SDK's `.with_streaming_response` lets code read the HTTP body itself, and its async form follows three rules. The required context manager is opened with `async with`. The piecewise methods `.iter_bytes()`, `.iter_text()`, and `.iter_lines()` are looped over with `async for`. The remaining methods, `.read()`, `.text()`, `.json()`, and `.parse()`, are awaited, as in `await response.json()`.

```python
import asyncio
from anthropic import AsyncAnthropic

client = AsyncAnthropic()


async def main() -> None:
    async with client.messages.with_streaming_response.create(
        max_tokens=1024,
        messages=[{"role": "user", "content": "Write a price-drop alert"}],
        model="claude-opus-5-6",
    ) as response:
        async for text in response.iter_text():
            print(text)


asyncio.run(main())
```